A cloud engineer named Dmitri runs Claude models on Amazon Bedrock for an insurance company. He wants employees to use their company login in Claude Desktop, and his first plan is to let the app present that login token straight to Bedrock.

That plan fails, because Amazon Bedrock itself does not accept the token. In Claude Desktop on third-party (3P), the `inferenceIdpOidc` object (since version 2.7032.0, used when `inferenceCredentialKind` is `external-idp`) sends the user's OpenID Connect token as a Bearer credential, so something in between has to validate it. On Bedrock, Dmitri does two things:

1. He sets `inferenceBedrockBaseUrl` to a proxy that checks the token.
2. He lists his models in `inferenceModels`.

The proxy must check the token's audience (`aud`), or it accepts any token from the company's tenant.